Planning a week of improvements to a logistics company's agent team, a tech lead lists four items: watch helper agents write live, start sessions in one call, tune how hard each agent works, and update agents without fetching a version first. He assumes that each item needs its own opt-in flag and starts hunting for four of them.

One header covers them all. In Claude Managed Agents, `event_deltas` on per-thread streams, `initial_events` on session create, `model.effort`, and the optional version on agent update all use the standard beta header `managed-agents-2026-04-01`. In the Anthropic Python SDK it is defined once and passed as `betas` on the calls:

```python
import anthropic

BETAS = ["managed-agents-2026-04-01"]
client = anthropic.Anthropic()
# pass betas=BETAS, for example to client.beta.agents.create(...)
```

The SDK calls for `initial_events`, thread-level `event_deltas` and `model.effort` also need `anthropic>=0.118.0`.